**Skills and hooks as parts of agent loops**

Skills and hooks in Claude Code serve a role beyond one-off customization. Skills are folders of instructions, scripts and resources that Claude loads dynamically, and hooks are handlers that fire on lifecycle events. According to Anthropic's June 18, 2026 article "Steering Claude Code," the two are also the building blocks for designing agent loops, which are repeating workflows that run until a stop condition is met.